A query that groups or filters by product works on Get Connector Usage in Claude's organization analytics API, but the same parameters cannot be carried over to every analytics endpoint. Sending `group_by[]=product`, or a `filter[]` entry on `product` such as `filter[]=product:chat`, gets rejected by `/apps/chat/projects`, because that endpoint has no support for the product dimension. Leave `product` out of both parameters when calling it.